`apply-seccomp` is a static binary shipped in the Anthropic Sandbox Runtime (srt) package, with builds for x64 and arm64. The seccomp BPF (Berkeley Packet Filter) filter that srt uses on Linux to block Unix domain socket creation is compiled into it. At runtime the sandbox detects the architecture of the system automatically and picks the matching build. Although the filter is specific to an architecture, it is independent of the C library (libc), so the binary works with glibc and with musl.